When an authentication library or service refuses an ID token from a sign-in with Claude, a beta feature, the cause may be that it expects a different signing algorithm than Anthropic used. For example, it might expect RS256 while the token is signed with ES256. To find out, read the token's header and check its `alg` value against the expected algorithm.